Priya has just joined a sell-side research desk and must write her first report on a company the firm has never covered. She wants to know which ways of putting a price on the company she should learn.

Anthropic's financial-services GitHub repository has a reference file on this, `valuation-methodologies.md`, in the initiating-coverage skill of the equity-research vertical plugin. It covers the three primary valuation methodologies of equity research. Discounted Cash Flow (DCF) values a company on the present value of its projected future cash flows. Trading Comparables values it by how similar companies are valued in public markets. Precedent Transactions is the third method. A fourth part covers Valuation Reconciliation. Priya can read the file at `plugins/vertical-plugins/equity-research/skills/initiating-coverage/references/valuation-methodologies.md`.